`POST /v1/agents/{agent_id}/pause` pauses an agent on a self-hosted Claude Managed Agents server, interrupting its running sessions and refusing new work until it is unpaused. Send it to `$ANTHROPIC_BASE_URL` with your own agent's ID. This example authenticates with the server API key and carries the beta header `managed-agents-2026-04-01`:

```bash
curl "$ANTHROPIC_BASE_URL/v1/agents/agent_local_011CYm1BLqPXpQRk5khsSXrs/pause" \
  -sS \
  --fail-with-body \
  -X POST \
  -H "x-api-key: $ANTHROPIC_API_KEY" \
  -H "anthropic-version: 2026-10-21" \
  -H "anthropic-beta: managed-agents-2026-04-01"
```